Imagine a worker that queues a follow-up job each time Claude Managed Agents reports `session.status_terminated` by webhook. If Anthropic retries the delivery, the worker sees that event again and could queue the job twice. Preventing this requires a value that identifies the event itself and survives retries. The payload's top-level `id` is that value: it is assigned per event, not per delivery attempt. In Python, with `event` as returned by the Anthropic SDK's `client.beta.webhooks.unwrap()`, and with `handled` and `queue_followup` belonging to the application:

```python
if event.id not in handled:
    handled.add(event.id)
    if event.data.type == "session.status_terminated":
        queue_followup(event.data.session_id)
```